**How downstream tools find a fraud run's artifacts**

Graders and other tools that act after a claims screening need to know where the run's output files are. The fraud-detection skill from Anthropic's anthropics/healthcare GitHub repository handles this by having Claude finish its response with the run directory's absolute path, standing alone as the last line in this form:

```
Run directory: <absolute $FRAUD_OUT_DIR>
```

Here `$FRAUD_OUT_DIR` is the environment variable that names the run's output directory.